**Headers and secrets in the MCP Inspector's Server Settings**

The **Headers** field in the Server Settings of the MCP Inspector web client is saved into the catalog, the file that holds the server list, exactly as written. Two other kinds of value are handled differently: OAuth client secrets and the `env:` values of stdio servers are sent to the Inspector's secret store. Header values do not get that treatment.